**Checking a generated deck for faults PowerPoint refuses or repairs**

Many chart and slide-XML faults that PowerPoint refuses or repairs can be caught right after a `pptxgenjs` script calls `writeFile()`. Anthropic's `pptx` skill (anthropics/skills on GitHub) has Claude run a check at that point and correct whatever turns up in the generator rather than in the packed XML. Coverage spans schema, relationships, content types, charts and slides, with a fix named per failure. Decks derived from a template need `--original src.pptx`, which keeps the template's XSD errors from being counted against the new file. The checker is `scripts/office/validate.py`.

```
python scripts/office/validate.py deck.pptx
```